A Python script that wants Claude Sonnet 5.5 to reply without reasoning first sends an ordinary Messages API request with one added argument. The example here defines no tools, so only text comes back, and the loop prints the `"text"` blocks. On this model, with effort at `high` or below, the added argument sets the thinking type to `"between_tools"`.

```python
client = anthropic.Anthropic()

prompt = (
    "Classify this support ticket as billing, bug, or feature "
    "request. Reply with the label only: The app crashes at login."
)

response = client.messages.create(
    model="claude-sonnet-5-5",
    max_tokens=1024,
    thinking={"type": "between_tools"},
    messages=[{"role": "user", "content": prompt}],
)

for block in response.content:
    if block.type == "text":
        print(block.text)
```